**Three conditions for the first eval run**

Before any edit is tried on a Claude-powered app, one eval run has to meet three conditions. The app is unmodified, every case in the eval set is included rather than one split, and each prompt is repeated the number of times picked as the rep count. A team that chose two reps, for instance, runs every prompt twice. The results go into `baseline/` and `_state.json`. In eval hill-climbing, this run is the baseline, the starting point that later rounds are compared with.